# Worked Example: One Report Through the CARM Test Flow

CARM, the Community Accountability Reporting Mechanism of the humanitarian organization Prosper Global, collects questions, suggestions, and complaints from program participants and their neighbors through hotlines, forms, help desks, and in-person conversations. Reports often arrive in a local language. Suppose a participant submits a form in Burmese with a question about assistance. In the test flow Prosper Global described in its Claude for Nonprofits case study, the report would move as follows.

1. Direct identifiers and the most sensitive content are screened and redacted before Claude handles the report.
2. Claude translates the Burmese text into clear English.
3. Claude tags the report by theme.
4. Claude proposes a severity grade against the team's six-level grading matrix and gives a short rationale.
5. A trained CARM staff member compares the output with the original report, then confirms or adjusts the grade.

This work runs in the Claude Enterprise interface, where the grading guidance is loaded as shared project knowledge. Step 5 applies to every report. "Claude never makes the final call," said Nayid Orozco, Prosper Global's AI Solutions and Delivery Manager, who added that communities can trust the process because accountability rests with a person rather than a model.

At the time of the case study, this flow was a pilot, not a fully integrated production system, and the team was checking results case by case before trusting Claude with anything live. The intended model was a shared Claude Project containing the CARM grading guidance and standard prompts. With it, a focal point, meaning the staff member who handles feedback in a given country, could get consistent translation, tagging, and a suggested grade without building the setup. Prosper Global also planned to connect this to Zendesk, its CARM feedback management system.